An application for Enterprise Frontier Safeguards (EFS), Anthropic's beta program, remains open to companies whose Claude-based product has outside users. What the application reaches depends on whether the product is a promptable offering, meaning one where outside people prompt the model and get open-ended responses. When the product is not one, the application covers both the product and the company's internal use. To set up EFS for that product, the company uses one user profile for its whole application.